**New to async tools on the Claude API. My slow job is done, but Claude has moved on in the meantime. What should the next message look like?**

Look at Claude's last response. Your output goes back as a late result, a `tool_result` block with the `tool_use_id` of the call that you first answered with `"status": "running"`. What surrounds it varies:

- If the last response had tool calls, put the late result in the `user` message that answers them.
- If the last response ended the turn, the late result can be the whole message. The exception is an empty response, one whose `content` has no blocks, which needs different handling.
- If the last response has a server tool call or an MCP connector call with no result yet, that is a separate case with its own handling.